`ccr_agent_proxy_rule_deleted`, an activity in the Claude Compliance API (`GET /v1/compliance/activities`), can arrive with both `deleted_with_profile` and `cascade_trigger_credential_id` unset. Two causes fit that pattern: a direct DeleteAgentProxyRule call, or a provisioning-link reject (RejectAgentProxyProvisionedCredential), in which an organization owner rejects a credential that a teammate submitted through a provisioning link. The reject case is recognizable because it also emits CcrAgentProxyProvisioningCredentialRejected with the same `rule_id` in the same batch.